**Website SEO Audit: a plugin in the Claude marketplace**

Website SEO Audit is a plugin made by Pagespool and listed in the Claude marketplace at claude.com/marketplace/plugins/website-seo-audit. The marketplace files it under two categories, Marketing and Websites. SEO stands for search engine optimization, the work of making a site appear well in search results, and the plugin's listing names one search engine in particular: Google.

The listing opens with the plugin's purpose: "Find out what keeps your website from showing up well on Google." It then describes three things that Claude does when the plugin is in use. First, Claude goes through the site page by page. Second, it singles out the one thing that the owner should fix first. Third, it writes new titles and descriptions that the owner can paste in. These are the listing's own statements about the plugin.

The listing also shows a developer tier, and for Website SEO Audit that tier is "Verified". The marketplace explains the label in one sentence: "Verified plugins come from developers whose identity Anthropic has verified." The statement concerns who the developer is, and in this case the developer named under "Made by" is Pagespool. An "Add to Claude" button appears on the same listing page.